Guaranteed schema validation on tool names and inputs is available for custom tools in the Claude Messages API. It is switched on by setting the optional boolean `strict` to true on the `Tool` object.

```json
"strict": true
```

For a cache control breakpoint at the tool, the same object accepts a `CacheControlEphemeral` value in the optional `cache_control` field. It also takes an optional array of maps under the name `input_examples`.